**I'm new to this. We use Claude Code through our Google Cloud project, on the version Anthropic manages. If I switch on auto mode, does anything look at what Claude is about to do, or do I have to set that up myself?**

Checking is the default behavior. Your provider is Claude Models on Google Cloud (Anthropic managed), which is the Claude API run by Anthropic and reached through a Google Cloud project. While a session is in auto mode, Claude Code by default asks that service to check Claude's actions before they run.

You can also confirm that the checks are active for the main conversation. On a direct connection with Claude Code v2.1.319 or later, send a prompt in auto mode, wait for the reply, run `/status`, and look for `Enabled` in the **Auto mode server** row.